**`tasks/get`**

`tasks/get` is the polling method of MCP Tasks, the Model Context Protocol extension for long-running operations. The client calls it with the `taskId` that the server returned when it created the task, and repeats the call until the task reaches a terminal state (`completed`, `failed` or `cancelled`). Every response carries the task's current status. For terminal states, the response also carries the final result or the error.